Grace runs a small online shop and edits its site with Claude Code. She wants a simple proofreading helper, but the examples she has seen list tools and models she doesn't understand, and she wonders how much she must fill in.

A custom subagent is a specialized assistant defined by a Markdown file with YAML frontmatter at the top. Only two frontmatter fields are required: `name`, a unique identifier, and `description`, which says when Claude should delegate to it.

```markdown
---
name: proofreader
description: Checks product page text for spelling and grammar mistakes
---

You proofread product pages and list each correction.
```

Fields such as `tools` and `model` are optional. Without `tools`, the subagent inherits every tool available to subagents. Without `model`, Claude Code picks the model using its subagent model order. Saved in `~/.claude/agents/`, the file works in all her projects.